**Which cities did the Claude SMB Tour visit, and did people pay to attend?**

Attendance was free. The Claude SMB Tour was a series of half-day workshops for small business owners that Anthropic ran with its build partner Tenex over the six weeks following the launch of Claude for Small Business, a Claude Cowork plugin. There were ten stops: Chicago, Tulsa, Dallas, Hamilton Township in New Jersey, Baton Rouge, Birmingham, Salt Lake City, Baltimore, San Jose and Indianapolis. Lina Ochman, Anthropic's Head of U.S. SMB, lists these locations in her September 10, 2026 article "What 1,000 small business owners taught us about AI."